**On Enterprise, yet the team analysis is out of reach**

A platform engineer at a software company set up Claude in a hybrid deployment, with inference running on the company's own cloud provider. Leadership now asks him for an automated write-up of what each team does with Claude and what it costs. The company is on Claude Enterprise, so he assumes the built-in analysis is open to them.

That analysis is smart reports, and the plan alone isn't enough here. Claude Enterprise organizations can't use smart reports if they use any of three setups: customer-managed encryption keys (CMEK), a HIPAA configuration, or a hybrid deployment that runs inference on their own cloud provider. His company falls under the third case, so he should tell leadership that the feature is unavailable. Enterprise organizations without these setups can use it after turning it on in their settings.